Wen, a backend developer for an online bike shop, has connected his store's systems to a class of his own and now needs his service to send a customer's message and get back something the front end can display.

With `shopping_agent_sdk` from Anthropic's `anthropics/commerce-agents` repository, he builds the options, opens a Claude Agent SDK client and runs a turn:

```python
from claude_agent_sdk import ClaudeSDKClient
from shopping_agent_sdk import make_options, run_turn

options, toolset = make_options(backend=MyStorefrontBackend())   # backend defaults to the mock
async with ClaudeSDKClient(options=options) as client:
    result = await run_turn(client, "I need a tent for two people", toolset=toolset)
```

`MyStorefrontBackend` stands for his own `StorefrontBackend`; leaving `backend` out uses the mock. The result has three fields. `result.text` is the reply, `result.ui` is a list of `{"component": ..., "payload": ...}` items to render, and `result.tool_calls` lists the tool names in the order they were called.